Web fetch budgets on Claude Platform can start from a ratio of roughly 250 tokens per kB of fetched content, which is what three typical cases work out to. An average webpage of 10 kB uses about 2,500 tokens. A large documentation page of 100 kB uses about 25,000 tokens, and a research paper PDF of 500 kB uses about 125,000. These figures are approximate examples for the web fetch tool, whose retrieved content is billed at standard token costs with no additional charge.